A data-analysis SaaS has grown from one server to three copies of the same service. Token renewal was safe on one machine, but now two copies can pick up the same customer at the same moment.

The service uses Linked billing, the Claude Platform OAuth beta feature that issues each customer an access token billing only them. Each refresh replaces the refresh token, so refreshes for one customer should not overlap. Anthropic's Python refresh sample holds one lock per connection, from reading the stored tokens until the new ones are saved:

```python
connection_locks: defaultdict[str, threading.Lock] = defaultdict(threading.Lock)

with connection_locks[connection_id]:
    tokens = load_tokens(connection_id)
    ...  # refresh, then save_tokens(...)
```

A `threading.Lock` works inside one process only and doesn't reach other replicas. The sample leaves that part to the developer, so this team must supply a lock that all three replicas share and hold it over the same span.